**`requestState` and URL mode elicitation in MCP**

`requestState` is where a Model Context Protocol (MCP) server encodes its own identifier when it has to correlate an elicitation across retries. This follows from the Multi Round-Trip Requests pattern introduced in the 2026-07-28 specification revision, in which servers return an `InputRequiredResult` and clients retry the original request. The retry is how a client learns the outcome of an out-of-band URL mode elicitation, so the server sends no completion signal.